**Tracing Claude calls in Python with an unmodified client**

A Python client for the Claude API can be created with an empty constructor and still produce OpenTelemetry spans (beta as of October 13, 2026). The SDK sends those spans to whichever tracer provider is global, and order matters: that provider has to be in place ahead of the earliest call that should appear in a trace. The function that makes it global is `trace.set_tracer_provider()`.

```python
import anthropic
from opentelemetry import trace
from opentelemetry.exporter.otlp.proto.http.trace_exporter import OTLPSpanExporter
from opentelemetry.sdk.resources import Resource
from opentelemetry.sdk.trace import TracerProvider
from opentelemetry.sdk.trace.export import BatchSpanProcessor

provider = TracerProvider(resource=Resource.create({"service.name": "otel-cookbook"}))
# Reads OTEL_EXPORTER_OTLP_ENDPOINT and OTEL_EXPORTER_OTLP_HEADERS from the environment.
provider.add_span_processor(BatchSpanProcessor(OTLPSpanExporter()))
trace.set_tracer_provider(provider)

client = anthropic.Anthropic()  # no tracing arguments
```